**Our audit log recorded only a version number for a Claude skill. Is that enough to look the version up through the API?**

No, you also need the skill's ID. The Claude Platform Skills API identifies a single version with two path values, the skill ID and the version:

```
GET    /v1/skills/{id}/versions/{version}    Get Version
DELETE /v1/skills/{id}/versions/{version}    Delete Version
```

`GET` fetches that version, and `DELETE` removes it. Neither URL can be built from the version alone, so change your logging to store the skill ID (a value such as `skill_abc123`) next to the version. To help track down the ID for the old entry, `GET /v1/skills` lists skills and `GET /v1/skills/{id}/versions` lists the versions of each.